Oliver builds a literature-review assistant on a Model Context Protocol (MCP) server. To stop his agent from abandoning slow report jobs, he plans to give it a tool that simply pauses between checks.

SEP-1686, the MCP Tasks proposal created 2025-10-20, weighed this fix. Adding a `wait` tool for the model does work around unreliable agent polling of a long-running tool, but it keeps the model from doing anything else concurrently.

Tasks avoid the trade-off because they are application-driven. A task is a durable state machine wrapping a request; the requestor attaches it through the `modelcontextprotocol.io/task` key in `_meta`, polls its state by task ID and retrieves the result later. Oliver should treat SEP-1686 as a historical record of the experimental feature in the `2025-11-25` specification. The current specification is authoritative, and the draft moves tasks into the `io.modelcontextprotocol/tasks` extension (SEP-2663).